**Design note: input set for the ticket-routing eval**

*Context.* Our ticket router calls Claude to assign incoming support tickets to a queue. Before rewriting its prompt, we want an eval: a set of input tickets, a runner and a grader. An export from the production logs gave us 420 candidate tickets.

*Decision on size.* The first version uses 70 tickets. A first eval for a Claude-powered app should land between about fifteen and a hundred inputs, and the set can grow later, so the remaining tickets are held in reserve. We rejected using all 420 now. Once a set goes well past a hundred cases, the app's owner stops reading every one, and an approval from someone who has not read the inputs does not serve its purpose. If we expand to the full export later, the owner will read a stratified sample (some tickets from each queue) and programmatic checks will cover the others.

*Decision on review.* The owner of the router receives all 70 tickets in full text, not a description of them. Comments that accompany the set must be quantitative: counts, named cases or measured scores. "Billing has 31 cases and shipping has 4" is acceptable. "Coverage looks reasonable" is not.

*Decision on storage.* These tickets come from production, so the approval meeting includes a second question besides representativeness: is the owner comfortable with exactly these 70 cases being committed to the repository? The answer has to refer to this specific set, and it is collected at the same time as the approval of the inputs.